**`skill_id: "pdf"` for generating PDF documents**

`pdf` is the ID of the pre-built Agent Skill that generates PDF documents in the Claude API. A Messages API request activates it through `container.skills`, together with the code execution tool that all Skills need. Here an initialized Python SDK `client` asks `claude-opus-5-6` for an invoice template:

```python
response = client.messages.create(
    model="claude-opus-5-6",
    max_tokens=16000,
    container={
        "skills": [{"type": "anthropic", "skill_id": "pdf", "version": "latest"}]
    },
    messages=[
        {
            "role": "user",
            "content": "Generate a PDF invoice template",
        }
    ],
    tools=[{"type": "code_execution_20260521", "name": "code_execution"}],
)
```